A churn report for a pet-sitting marketplace keeps showing zero departed sitters, though the team offboarded several last month. The script lists stored logins and looks for retired ones, and it never finds any.

The marketplace's agent runs on Claude Managed Agents (beta, header `managed-agents-2026-04-01`), with one vault, a per-user collection of third-party credentials, for each sitter. Offboarding archives the vault, which purges its secrets and retains its records. Those records exist, but list calls for vaults and for credentials exclude archived entries by default. The script has to ask for them:

```
include_archived=true
```

With that parameter, archived vaults and credentials appear in the paginated, newest-first results, and any audit of archived records needs it. Sitters whose vaults were deleted will stay missing, because delete is a hard delete that retains no record.